**How to enable HIPAA on a Claude Enterprise plan**

An eligible Claude Enterprise organization can turn on HIPAA from its organization settings without a sales or legal cycle. The Business Associate Agreement (BAA) is click-to-accept inside the flow, so nobody signs and returns a separate document. This self-serve BAA is a standard agreement and can't be modified.

**Who does it.** Only the organization's Primary Owner can accept the BAA and enable HIPAA. Other Owners and Admins can't complete the flow for the organization, so they need to ask the Primary Owner to sign in.

**What to know first.** The decision is one-way: once HIPAA is enabled and the BAA is accepted, organization settings offer no way to reverse it. Certain settings across the organization also return to their defaults. The onboarding modal and the Implementation Guide for HIPAA Entities describe what changes. You must review both the BAA and the guide before accepting.

**Steps**

1. Sign in to Claude as the Primary Owner and open Organization settings > Data and privacy.
2. Go to HIPAA Compliance.
3. Click "Enable" to open the consent flow.
4. Download the Business Associate Agreement, review it, and click "Next."
5. Download the Implementation Guide, review it, and click "Next."
6. Click "Accept and enable HIPAA." This click constitutes acceptance of the BAA.

**Confirm the result.** A checkmark appears in the HIPAA Compliance section, showing that the organization is configured to process protected health information (PHI) through Claude in accordance with HIPAA. No checkmark means that HIPAA isn't enabled. Enabling HIPAA alone leaves Claude Code and Cowork outside the BAA. The Primary Owner must also apply the separate HIPAA configuration to Claude Code (local mode) and Cowork (local mode).